**Q: I'm new to Zoom bots on Linux and worried my code will break every time Zoom updates the SDK. Does Anthropic's plugin repo have anything on this?**

Yes. Anthropic's knowledge-work-plugins repository on GitHub contains a partner-built Zoom plugin, a Claude plugin for planning, building and debugging Zoom integrations. Among its Meeting SDK references is a guide titled "High-Level Scenarios for Meeting SDK Linux." That guide covers common bot architectures, including a transcription bot and a recording bot that captures video and audio. It concentrates on patterns that remain stable across SDK versions, and it pairs them with flexible approaches for handling API changes. Examples of those approaches include compile-time macros for field names that differ by version and runtime checks of what the SDK allows.